**Identifying a Claude model line**

Five Claude model lines have named values in the beta Models API of the Claude platform: `"opus"`, `"sonnet"`, `"haiku"`, `"fable"` and `"mythos"`. Code that branches on the line should not treat that list as final, since Anthropic's reference says that "More lines may be added as new values." The type that carries one of these strings, and so says which line is meant, is named `BetaModelLine`.